**Q: Which Excel functions does the comps-analysis skill use for peer statistics?**

The formula reference in the comps-analysis skill (anthropics/financial-services) lists seven statistical functions for comparable company analyses:

```excel
=AVERAGE(range)          // Simple mean
=MEDIAN(range)           // Middle value
=QUARTILE(range, 1)      // 25th percentile
=QUARTILE(range, 3)      // 75th percentile
=MAX(range)              // Maximum value
=MIN(range)              // Minimum value
=STDEV.P(range)          // Standard deviation
```

Here `range` stands for the cells that hold the peer companies' values for one metric. The second argument of `QUARTILE` picks the percentile: 1 returns the 25th and 3 returns the 75th. `AVERAGE` gives the simple mean and `MEDIAN` the middle value, `MAX` and `MIN` give the extremes, and `STDEV.P` gives the standard deviation.